"Requesting higher limits" is the Claude Platform documentation topic that describes how an organization asks for its Claude API limits to be raised. The API enforces rate limits, which cap requests and tokens per minute, and spend limits, which cap monthly cost. An organization is placed on a usage tier automatically, and requesting higher limits is an action it can take itself.